**Q: My Anthropic profiles live in a non-standard folder. How do I get Claude Code to look there?**

Set the `ANTHROPIC_CONFIG_DIR` environment variable to that folder. It overrides the path of the Anthropic configuration directory, which is the directory that contains your Anthropic profiles.

```json
{
  "env": {
    "ANTHROPIC_CONFIG_DIR": "/home/you/anthropic-config"
  }
}
```

When you set it under the `env` key of a settings file, as shown here, write the absolute path. Claude Code copies those values exactly as written and no shell processes them, so `~` or `$HOME` would stay as typed. Also check the name: `CLAUDE_CONFIG_DIR` looks similar but is a different Claude Code variable.